An amateur astronomy society publishes a monthly bulletin drafted by an agent. The editor wants discovery kept narrow, limited to a telescope vendor's docs and a preprint site, but members also paste in links from anywhere, and those should open unless they point at an ad server. Claude Managed Agents handles this because domain filters belong to each tool separately: `web_search` (finding pages) and `web_fetch` (reading a URL) each carry their own list inside `agent_toolset_20260401`.

```json
{
  "type": "agent_toolset_20260401",
  "default_config": { "permission_policy": { "type": "auto" } },
  "configs": [
    { "type": "web_search", "name": "web_search", "enabled": true,
      "allowed_domains": ["docs.example.com", "arxiv.org"] },
    { "type": "web_fetch", "name": "web_fetch", "enabled": true,
      "blocked_domains": ["ads.example.com"] }
  ]
}
```

Mixing list types across the two tools is fine. Putting `allowed_domains` and `blocked_domains` together on a single entry is what the platform disallows.